A synthetic eval that still runs next quarter beats one built from real traffic that must be discarded before then. Once the underlying production records are gone, the team has no way to repeat the measurement on its Claude-powered app. For that reason, `/claude-api build-eval` confirms that production logs are usable in practice, meaning they can be kept, before it samples them as eval inputs, even though logs otherwise rank first among the input sources.